**Q: If I give Claude a task budget, is that a hard cap that cuts my agent off at the number?**

Treat it as guidance. Task budgets are a Claude Platform feature for long agentic tasks, and the token budget they give Claude is advisory. Its purpose is to help the model self-regulate as it works through the task.

The scope is the full agentic loop, so the budget covers the whole run of steps and not one response. That separates it from the effort parameter: top-level `output_config.effort` in the Messages API applies to a single request and sets how much work goes into the response. Reach for a task budget when you want Claude to self-regulate its token use over a long agentic job.